The AI-Assisted Agent Generation Template in the plugin-dev plugin claims four advantages for generating Claude Code plugin agents with AI assistance. It calls the approach comprehensive, explaining that "Claude includes edge cases and quality checks". It calls it consistent because it follows proven patterns, fast because it takes seconds versus manual writing, and complete because it provides a full system prompt structure. The template states these claims without naming a particular Claude model version.